The virtual host of an online escape room needs fresh instructions once the players unlock the second chamber. The developer's workaround has been to paste stage directions into the players' own chat messages, because rewriting the host's standing instructions mid-game seemed impossible.

Rewriting them is indeed ruled out. In Claude Managed Agents, the configured `system` field (the system prompt) is fixed for the session's lifetime, and among agent-configuration fields `sessions.update()` can change only `tools` and `mcp_servers`.

Adding to the instructions is supported, though. Sending a `system.message` event between turns appends system-level context to the session, which suits notes about the new chamber. The event adds context and leaves the configured `system` field as it was. A game that needs a wholly different prompt from the agent's own should set `system` through `agent_with_overrides` when the session is created.